The QuickBooks in Claude plugin records the actions taken with it in QuickBooks, and the books remain there. A traceable ID ties each change to the conversation behind it, so the user can see what Claude proposed and what was approved. Users choose what to share with Claude and can disconnect the plugin at any time.